**Q: Steps to put a spending limit on one org in Claude for Government?**

You need to be a tenant administrator. The limit is called a spend cap, and it restricts what one organization can spend from its billing account on self-managed seat tiers.

1. Open the **Billing** page and find the billing account the organization is linked to.
2. In that account's **Spend caps** section, click the organization's row to expand the editor.
3. Enter a dollar amount for the **5-hour cap**, the **7-day cap**, or both.
4. Click **Save caps**.

A field left blank means no limit on that window, while $0 refuses the organization's requests billed to the account. The change applies immediately after you save.